An investor (LP) holding several funds can add up underlying exposure across all of them to see where the portfolio is concentrated. The Chronograph LP plugin for Claude groups this look-through exposure along six dimensions: company, sector, geography, vintage, strategy and currency. Concentration is surfaced with the Chronograph top-exposures tool, and the component responsible is `chronograph-look-through-exposure-scan`.